Ten minutes into arranging a film festival's screening schedule, the programmer learns that the main theater is closed on Sunday. The agent is still busily filling Sunday slots, and the app's only option so far is to let it finish and then start over.

Claude Managed Agents, in beta, lets you stop and redirect a working agent. Send a `user.interrupt` event to halt it, followed by a `user.message` with the new direction. In the Python SDK, both can go in one call:

```python
client.beta.sessions.events.send(
    session.id,
    events=[
        {"type": "user.interrupt"},
        {
            "type": "user.message",
            "content": [
                {"type": "text", "text": "Instead, move all Sunday screenings out of the main theater."},
            ],
        },
    ],
)
```

The interrupted turn ends first, and the agent then starts its next turn with the message you sent after the interrupt. The call itself returns once the events are queued, which can be before the agent has stopped.